How much work a fake HTTP layer needs for `anthropic` Python SDK 1.x depends on how it intercepts requests. Tools that patch the `httpx` module, `respx` among them, lose sight of the SDK's traffic and require `httpx2.alias_httpx()`. A fake that plugs a handler into the client's transport needs nothing more than an import swap from `httpx` to its fork `httpx2`. Its handler is then typed from `httpx2.Request` to `httpx2.Response`, and the client is written as `httpx2.Client(transport=httpx2.MockTransport(handler))`.